A platform engineer is tired of waiting to try new models after they come out, and he asks how a large company keeps pace without loosening security. Thomson Reuters does it by running Claude in Amazon Bedrock. According to Anthropic's case study, Amazon Bedrock enables Thomson Reuters to rapidly test and deploy new Claude models while maintaining strict security standards.

Thomson Reuters CTO Joel Hron was specific about timing: "Amazon Bedrock lets us test new models the day they're released. It's essential to our development process." The case study adds that Bedrock provides the robust security infrastructure needed for sensitive professional data, so the engineering teams can test new models and features quickly. It also says Bedrock's enterprise-grade infrastructure let Thomson Reuters build a consistent technology stack.